# Which Claude Tag settings page do you need?

Claude Tag, which brings Claude into Slack workspaces and channels, keeps its settings on claude.ai. They are spread over several pages, and each page owns one kind of setting, so start from what you want to change.

**Access, behavior, or restrictions for channels.** Open Organization settings > Claude Tag at `claude.ai/admin-settings/claude-tag`. Most of what is there is set per workspace and channel. Most controls require the Owner role in your Claude organization; on the Enterprise plan, the Claude Tag Admin permission also works.

**How much Claude Tag may spend.** An admin sets spend limits on the usage page at `claude.ai/admin-settings/usage/claude-tag`, which also shows each channel's spend against those limits. Organizations that bill through a reseller don't have this page.

**How long sessions are retained.** The **Retention period for Claude Tag sessions** setting sits outside the Claude Tag admin page, under Organization settings > Data and privacy at `claude.ai/admin-settings/data-privacy-controls`. On the Enterprise plan, an Owner changes it, as can a member whose custom role sets **Privacy** to **Can manage**.

**One channel's instructions.** Follow the **Configure** link in the footer of a Claude reply in that Slack channel.

**Your own tools.** The personal connectors on your claude.ai account apply in DMs and to your own tasks in channels.

**Claude Managed Agents.** None of these pages apply. Managed Agents is configured separately, on the Claude Platform.